Anthropic's article "Building AI agents for startups" advises founders to develop multi-purpose capabilities as they scale their use of agents. A multi-purpose capability is a foundational agent skill that can tackle several problems. The article contrasts this with creating a separate solution for each need, and it recommends the foundational, reusable approach over the one-off one.